Binder Gauntlet's developability reference, in the anthropics/life-sciences repository, tells Claude never to describe a de novo protein sequence as "human-like". It separates what can be computed about immunogenicity from what must be tested. According to the reference, the computable levers are epitope density and aggregation risk. The decisive assays are in vitro, and it names two: MAPPs and donor T-cell assays.